**Base64 in tool output on Claude Fable 5.1**

Base64-encoded data returned by a tool into Claude Fable 5.1's context can set off a safeguard false positive. In that case the model's safety classifiers block a benign request, and the Claude API response carries `stop_reason: "refusal"`. The recommended fix is to remove the tools that return such data. Base64 tool output is one of three known triggers, alongside compile-check phrasing and lesser-known programming languages.